Ungrouped members need to be caught and placed in the appropriate groups before a Claude Enterprise organization migrates to custom roles, because people migrated without group or role coverage lose all governed features. There are two ways to spot them. One is to narrow the on-screen list with the Role and Group filters. The other is to review a downloaded file of all members, which includes role and group columns, by clicking "Export CSV." Both are on Organization settings > Members.